**`has_more` and short pages in List projects**

`has_more` in the response of `GET /v1/compliance/apps/projects` (List projects, Compliance API) tells a client whether records exist beyond the current result set. It can be true even when the page's `data` array holds fewer projects than the `limit` query parameter allows, and even when `data` is empty. The size of a page is therefore no evidence that the listing has ended.